On Tuesday, event planner Luis worked out a venue checklist with Claude inside Slack. On Thursday he opens claude.ai, scrolls through his chats, and can't find it. He suspects that it was lost.

He is looking in the wrong place. Conversations started with Claude in Slack don't appear in claude.ai chat history, because each platform keeps its own conversation history. The place to look for the checklist conversation is Slack, where it began.

Two things affect how long it stays. If Luis disconnects, his Slack conversations with Claude are deleted within 30 days. His workspace's Slack retention policies also apply to the messages in Slack. Before disconnecting his Claude account on the Claude app's **Home** tab in Slack, he should keep that 30-day deletion in mind.